**Our collector gets `claude_code.managed_settings_resolved` more than once per session. How do I tell which one is which?**

Check the `managed_settings.trigger` attribute. Claude Code (v2.1.274 or later) exports this OpenTelemetry event with one of three trigger values:

- `"startup"` marks the event logged when the session begins.
- `"change"` marks a later event, sent because the managed settings or the state of the policy helper changed while the session was running.
- `"refused"` means a managed settings policy stopped the session.

For a per-machine inventory, filter on `startup`. To find machines where policy stopped the session, filter on `refused` and read `error.type`. Note that an interactive session in a folder the user hasn't trusted doesn't export the refusal event.